Invisible, read-only access to a Zoom meeting is the job of an RTMS bot, according to the partner-built Zoom plugin for Claude. Other needs lead to a different choice: appearing in the participant list, using chat, reactions or similar meeting features, controlling local recording, or handling meetings that are your own or for which you have user consent. In those cases the plugin's Meeting SDK Bot (Linux) guide recommends a Meeting SDK bot.